The Rust SDK for Claude has no tool runner, and the CLI ships without a `tool_runner` helper. Client-side compaction, configured through `compaction_control` to replace conversation history with a summary, lives in the tool runner, so both tools lack it. In each case the route is server-side compaction, which takes place on Anthropic's servers and does not require any integration on the SDK side.